# Input and output of `stop-hook-nudge.sh`

`stop-hook-nudge.sh`, the reference Stop hook for Claude Code self-hosted runners, takes the hook's JSON payload on stdin and answers on stdout. A Stop hook runs when Claude finishes responding. To nudge Claude to keep going, the script prints a JSON object with `decision` set to `block` and a `reason`:

```sh
printf '{"decision":"block","reason":"There are uncommitted changes in the repository. Please commit and push these changes to the remote branch."}'
```

To let Claude stop, it prints nothing. Self-hosted environments are in public beta on Team and Enterprise plans.